A person asking where the chip is in their passport or ID card is a case that the Superpass plugin in the Claude marketplace covers with a specific component. Working from Superpass's research, that component gives the chip's location and explains how to hold an iPhone so that it reads the chip. Its description names this question as an occasion to use it, and the component is called `superpass-passport`.